A `wag` credential, used for workload authorization grants in Claude Managed Agents (a by-request beta on the Claude API), specifies which MCP server to call. It doesn't specify which agent is calling. Several agents can therefore share one vault without sharing an identity. The grant that Anthropic signs for each agent, a short-lived JWT, carries that agent's own ID, and each agent gets a separate access token.